**An upgrade checklist item for deployments that copy files**

Every upgrade of self-hosted Claude Managed Agents on Kubernetes has one more step if the environment copies files in and out of its sandboxes (`sandbox.files.enabled` is `true`). Sandbox pods depend on the copying container's image and can't start when it's missing. So, when you move to a new release, use that release's archive to build a new copy of the image, `cma-filesync`. The copying is part of the Files API, a preview feature on self-hosted servers.